**Q: To support Agent Skills, do I need to write a keyword matcher in my harness that decides which skill fires?**

Most implementations don't. They rely on the model's own judgment rather than harness-side trigger matching or keyword detection. The model reads the catalog of skill names and descriptions, decides that a skill is relevant to the current task, and loads it.

That loading step is called activation, and it is tier 2 of progressive disclosure, the three-tier strategy of catalog first, instructions second and resources third. Activation delivers the skill's full instructions into the conversation context once the skill has been selected, and either the model or the user can do the selecting.